**Q: I wasn't DMing anyone! I typed into the Claude panel in Slack and got told my account "doesn't have access in this organization yet". Aren't channels supposed to work for everyone?**

Real channels don't depend on your seat, but that panel isn't a channel. For Claude Tag, Slack's assistant panel and the Claude app's **Messages** tab both count as DMs, even though neither looks like one. They therefore carry the one-to-one DM requirement: a seat that includes Claude Code or, on the Enterprise plan, Cowork access on a **Standard** seat or a usage-based **Chat** seat. To get help right away, go to an actual Slack channel and mention `@Claude`. For DM access, ask your Claude admin about your seat assignment.